**Pairs of terms that are easy to confuse in Voyage AI work**

Anthropic has no embedding model of its own, and Voyage AI by MongoDB is one provider of them. These three pairs come up when using it.

**`embeddings` and `embedding`.** The plural is an attribute in the `voyageai` Python package. With `vo` as a `voyageai.Client` and two strings in `texts`, this call fills `result.embeddings` with two vectors of 1024 floats each:

```python
result = vo.embed(texts, model="voyage-4", input_type="document")
first, second = result.embeddings[0], result.embeddings[1]
```

`embed()` takes a few more arguments than the ones shown. The singular is a JSON field in the HTTP response of the Atlas Embedding and Reranking API's embeddings endpoint. There, a `data` array holds one object per vector, each with `"object": "embedding"`, the floats under `embedding`, and a zero-based `index`. Next to `data` sit `"object": "list"`, the `model` name, and `usage` with its `total_tokens` count.

**Atlas model API key and Voyage AI platform key.** The first is created in a MongoDB Atlas project, and the second comes from the Voyage AI platform. They are separate kinds of key. For applications that hold the second kind, MongoDB documents a migration to the Atlas Embedding and Reranking API.

**The Atlas API and AWS Marketplace.** Both are ways to get Voyage AI models. On AWS Marketplace the models are offered under MongoDB's seller profile, and MongoDB's documentation explains the deployment in "Deploy Voyage AI models using AWS Marketplace".